# Setting up a server-side conversation before the first turn

To prepare a server-held conversation in Go without sending anything yet, build a message thread (beta) in the Anthropic Go SDK. The settings are the ones you would hand to `New`, such as the model and the token limit, and the first request happens only when the first turn is sent. The constructor is `client.Beta.Messages.NewThread(...)`.

```go
thread := client.Beta.Messages.NewThread(anthropic.BetaMessageThreadCreateParams{
	Model:     anthropic.ModelClaudeSonnet5_6,
	MaxTokens: 1024,
	System:    []anthropic.BetaTextBlockParam{{Text: "You are a concise assistant."}},
})
```